**Q: The scaffold finished and passed its checks. What now?**

A: `/scaffold-commerce-agent`, from the commerce-builder plugin in anthropics/commerce-agents, ends by printing next steps:

- Commit the scaffold with the decision record, the plan written into your `CLAUDE.md`.
- Confirm that `requirements.txt` pins the packages at the recorded ref or vendors them.
- Wire the stubs, the session store, and the checkout handoff left as TODOs.
- Run `/add-commerce-flow` with `search-discovery` or `performance-insights`, then `/author-commerce-evals` once a flow works.
- Read the reference repo's `docs/deployment.md` and `docs/safety.md` before exposing the agent.

`/add-commerce-flow` adds one shopping or merchant flow to the agent, and `/author-commerce-evals` builds the eval suite.